Some Claude apps gateways have a forward proxy as their only egress. For such a deployment, outbound requests can skip local hostname resolution and pass the hostname to the proxy instead, and this covers every outbound request. Claude Code, Anthropic's agentic coding tool, introduced the switch for this behavior in release 2.1.277:

```
CLAUDE_GATEWAY_PROXY_IS_EGRESS_BOUNDARY=1
```